**Q: We route LLM traffic through our own gateway. For the Agent SDK runtimes in commerce-agents, I assume the model ids stay the normal Anthropic ones and I only change the URL and auth?**

That's right. Through an in-house gateway the model ids are first-party ids. The required variable is `ANTHROPIC_BASE_URL`, and you authenticate with either `ANTHROPIC_AUTH_TOKEN` or `ANTHROPIC_API_KEY`. `ANTHROPIC_CUSTOM_HEADERS` is the optional variable that the commerce-agents deployment guide lists for this target. With the `options` object returned by `make_options()`, the setup looks like this:

```python
options.env.update({
    "ANTHROPIC_BASE_URL": "https://llm-gateway.internal.example",
    "ANTHROPIC_AUTH_TOKEN": "your-token",
})
```